Four charts are done: revenue by product, revenue by geography, a DCF sensitivity heatmap and a football field of valuation ranges. The research supervisor reviewing the work wonders whether the chart stage ends there.

It does not. Those four are the mandatory charts in Task 4 (Chart Generation) of the initiating-coverage skill, part of the equity-research plugin in Anthropic's financial-services repository. Step 4 then tells Claude to complete 25 required charts by creating all the remaining ones on the required list. The skill's reason is that each chart has a specific purpose in Task 5. The required charts are arranged in six groups: Investment Summary, Financial Performance, Company 101, Competitive & Market, Scenario Analysis and Valuation. The supervisor can use those group names to check what remains to be made.